A bike-repair shop's booking agent must check free slots, reserve one, and recover if the reservation is refused. Nobody can say beforehand how many rounds that takes.

An agentic loop on the Claude API fits: keep going while `stop_reason` is `"tool_use"`, answering each `tool_use` block with exactly one `tool_result`, failed or not. Append Claude's turn, append all results as a single user message, and call again with unchanged `tools`. In the Anthropic Python SDK, after a first `response`, with `run_tool` as your dispatcher:

```python
while response.stop_reason == "tool_use":
    tool_results = []
    for block in response.content:
        if block.type == "tool_use":
            try:
                result = run_tool(block.name, block.input)
                tool_results.append({
                    "type": "tool_result",
                    "tool_use_id": block.id,
                    "content": json.dumps(result),
                })
            except Exception as exc:
                tool_results.append({
                    "type": "tool_result",
                    "tool_use_id": block.id,
                    "content": str(exc),
                    "is_error": True,
                })

    messages.append({"role": "assistant", "content": response.content})
    messages.append({"role": "user", "content": tool_results})

    response = client.messages.create(
        model="claude-opus-5-6",
        max_tokens=1024,
        tools=tools,
        messages=messages,
    )
```